**Our rate limit usage on the Claude API looks higher than our count of answered requests. Do instant refusals with no output use up quota?**

They do. A request refused before Claude produces anything comes back as a 200 response with `stop_reason: "refusal"` and an empty `content`, leaving you nothing to save. It still counts against your rate limits.

The timing makes no difference here. A refusal that arrives partway through, with some blocks already in `content`, counts as well. Include both cases when you reconcile usage, and remember that resending the same request to the same model usually earns another refusal. Billing is a separate matter from rate limits, and the refusals and fallback pricing rules decide which refusals are billed.